**`contentBlockDelta()` and `delta().text()` for extracting text**

`contentBlockDelta()` and `delta().text()` are the two accessors that lead from a `RawMessageStreamEvent`, one chunk of a streamed Claude message, to its generated text in the Anthropic Java SDK. Chain them onto the event stream with `flatMap`. The first step yields the content block delta events, the second yields their text deltas, and `textDelta.text()` gives the text to print.

```java
try (StreamResponse<RawMessageStreamEvent> streamResponse =
         client.messages().createStreaming(createParams)) {
    streamResponse.stream()
        .flatMap(event -> event.contentBlockDelta().stream())
        .flatMap(deltaEvent -> deltaEvent.delta().text().stream())
        .forEach(textDelta -> IO.print(textDelta.text()));
}
```